Whether a Claude for Outlook manifest needs a `graph_client_id` depends on the app in use: an organization's own Entra app means the value must be captured, while Anthropic's app needs none. The `/claude-for-msft-365-install:setup` wizard settles that question before it generates the manifest, during a step that every Outlook deployment requires. In that step a Global Admin opens a single URL and clicks Accept, granting Microsoft Graph admin consent.